**Q: What headers do I need on Claude Compliance API calls besides my key?**

Send `anthropic-version` on every request. The Compliance API, whose endpoints live under `/v1/compliance/*`, requires that header to name an available API version, such as `2026-10-21`. For an organization using a Compliance Access Key or an Admin API key, the key goes in `x-api-key` and the version header sits beside it. This cURL call fetches the most recent Activity Feed event and works with any key carrying the `read:compliance_activities` scope:

```bash
curl --fail-with-body -sS \
  "https://api.anthropic.com/v1/compliance/activities?limit=1" \
  -H "x-api-key: $ANTHROPIC_COMPLIANCE_ACCESS_KEY" \
  -H "anthropic-version: 2026-10-21"
```

Use the same version header on the other compliance endpoints too.